Kenji added a handler to log why an agent run ended with an error result, but his support bot only ever prints an exit code. His general process-failure clause sits higher in the `try` statement and catches the exception first.

Order matters in the Claude Agent SDK for Python because `ResultError` (the run ended with an error result) is a subclass of `ProcessError` (the process failed). The pattern wraps the `query()` loop in `try` and catches `CLINotFoundError`, then `ResultError`, then `ProcessError`, then `CLIJSONDecodeError`:

```python
from claude_agent_sdk import (
    query, CLINotFoundError, ResultError, ProcessError, CLIJSONDecodeError,
)

try:
    async for message in query(prompt="Hello"):
        pass
except CLINotFoundError:
    print("Please install Claude Code")
except ResultError as e:
    print(e.result or e.errors)
except ProcessError as e:
    print(f"Process failed with exit code: {e.exit_code}")
except CLIJSONDecodeError as e:
    print(f"Failed to parse response: {e}")
```

Moving the `ResultError` clause above `ProcessError` lets Kenji's handler run.